`ANTHROPIC_BASE_URL` tells Claude Code where to find an LLM gateway, and a wrong or unreachable value doesn't produce an immediate error. Claude Code retries the connection with backoff and can print nothing for several minutes before it reports the problem. If a test command seems stuck, open the gateway log instead of waiting it out. A log with no arriving request means the variable doesn't point at the gateway.